**Has anyone laid out a concrete example of rolling out Claude Tag on Claude Enterprise? Abstract frameworks aren't helping me.**

Claude Academy works through one with an organization called Pluto, four months into its Claude Enterprise rollout. Claude Tag is the Slack surface in beta on the Team and Enterprise plans.

Pluto gave Claude Tag only to units whose work already runs in Slack threads. Its spend owner set Claude Tag's own limits alongside the existing caps.

On risk, Pluto noted that, as the beta stands, Claude carries a channel's access no matter who talks to it. It therefore kept the default that blocks Claude in channels with a guest present, and kept Claude Tag off for Payments & Trust, its regulated group. The risk owner signed that choice.